**Q: If I want Microsoft rather than Anthropic running inference for Claude in Microsoft Foundry, I just choose the Azure option, right?**

No. Claude in Microsoft Foundry has two hosting options, Hosted on Azure and Hosted on Anthropic, and Anthropic operates the inference service under both. What the choice controls is the infrastructure underneath that service. With Hosted on Azure, the Anthropic-operated service runs on Azure infrastructure. With Hosted on Anthropic, the Anthropic-operated service runs on Anthropic's own infrastructure. You select one of the two when you configure a deployment, which is the model instance that your API calls target. Neither option hands operation of the model to Microsoft, so read the label as "where it runs" and not "who runs it."